**Committing gateway configuration without committing secrets**

Placeholders such as `${OIDC_CLIENT_SECRET}`, `${GATEWAY_JWT_SECRET}` and `${GATEWAY_POSTGRES_URL}` are expanded from environment variables, which keeps secret values out of the repository. They fill `oidc.client_secret`, `session.jwt_secret` and `store.postgres_url`. Generate the JWT secret with:

```bash
openssl rand -base64 32
```

The remaining minimal keys are `listen` (`host: 0.0.0.0`, `port: 8080`, `public_url`), `oidc` (`issuer`, `client_id`, `allowed_email_domains`, `userinfo_fallback`), `session.ttl_hours: 1` for session lifetime, `upstreams`, and `auto_include_builtin_models: true`. Together they make up `gateway.yaml` for Claude Code's Claude apps gateway.